Twelve project ideas are on a clinical development director's whiteboard, and he has funding to try only a couple with AI. He also worries that nobody has said how the trial runs will be judged.

"Launch a pilot," the second part of Anthropic's The Enterprise AI Transformation Guide for Life Sciences, deals with both concerns under the heading "Choose the right projects and learn rigorously from every one." It presents use cases that work best for pilot programs, including scientific documentation, literature synthesis and protocol analysis, which gives the director a list to compare with his own. It also teaches how to set success metrics before going live, and how to design pilots that create cross-functional momentum.